**Q: On Claude Enterprise, I'd like our tooling lead to look after plugins without making her an Owner. I gave her a custom role, and she can see the list, but there's no way to add anything. What did I miss?**

Her role probably only views libraries. On Claude Enterprise, a custom role can include viewing or managing the organization's libraries, and either one opens the plugin settings in **Organization settings**. The permission is the **Libraries** row in the roles editor at **Organization settings > Roles**. A view-only role shows the settings without the **Add** menu or **Add plugins** button and without the availability settings, which matches what she sees. Change the **Libraries** row so that her role manages libraries rather than only viewing them.